A deploy rewords a tool's description while conversations with Claude Haiku 5.5 are still open. Because that model has preserved thinking, which binds each `thinking` block to the tools and messages before it, sending the rebuilt definition under the same name breaks the match. Without any beta, either give the revised tool a new name or keep sending the original bytes until the conversation ends, living with the outdated definition. Updating the description or schema append-only under the existing name needs a `tool_addition` carrying the new definition, available only with the Claude API beta `inline-tools-2026-09-15`.